If a link to Anthropic's Verification Portal ends up with the wrong person, generating a replacement won't disable it. The Claude API hands back a new URL on every call but doesn't cancel the ones issued before. The misdirected link remains usable by its holder, and can be opened repeatedly, until its `expires_at` time arrives. For this reason a user profile enrollment link should go solely to the end customer it was made for.